**Our commerce agent's overall eval score rose one point since yesterday's live run. That means the change helped, doesn't it?**

It does not show that. The commerce-evals skill in the commerce-builder Claude Code plugin (anthropics/commerce-agents) puts it this way: "Diff failure sets; a topline moving a point between live runs is noise." The topline is the overall score for the run, and a one-point move in either direction between live runs is treated as noise. The skill has you compare the failure sets instead, which are the lists of cases that failed in each run. Diffing yesterday's list against today's shows which cases newly fail and which now pass.